**Do I have to enable the session viewer?**

*Setting up Claude Managed Agents for the first time. Is there a flag that turns on the Console's session viewer, and does it depend on which Claude model my agent uses?*

There is nothing to switch on. The session viewer, the Claude Console tool for inspecting what an agent did in a session, is always on for Managed Agents. It is in beta on every model, and that holds for both the Claude API and Claude Platform on AWS. What your Managed Agents API requests do require is the beta header `managed-agents-2026-04-01`. Access to the viewer is limited to Developers and Admins, who open it from the Sessions page at `platform.claude.com/sessions`.